**Q: Is there a built-in way to have the Claude API drop stale tool output for me, or do I need to edit the message list myself?**

It's built in as the `clear_tool_uses_20250919` context edit. The API counts tokens and triggers clearing server-side, keeps `tool_use` and `tool_result` blocks correctly paired, and lets you exempt specific tools, which is useful when the memory tool is also active. This Python configuration is used with the `context-management-2025-06-27` beta:

```python
context_management={
    "edits": [{
        "type": "clear_tool_uses_20250919",
        "trigger": {"type": "input_tokens", "value": 30_000},
        "keep": {"type": "tool_uses", "value": 4},
        "clear_at_least": {"type": "input_tokens", "value": 10_000},
    }]
}
```

Old tool results are dropped whenever context climbs past 30,000 input tokens, and the four most recent results survive each clearing.